The `smb-onboard` skill in Anthropic's Small Business plugin has a single locale question for cases where neither an accounting ledger nor a storefront is connected, or where the connected record is missing a field. Claude asks it during the onboarding interview: "Which country is the business in, and what currency do you invoice in?" The financial year end may then default to the country's common convention, but only after the owner confirms it.